A smart-home troubleshooting bot keeps its replies brief with a tight output limit, yet the logs show the expert model it consults writing more tokens than that limit allows.

In a Claude Messages API request with the advisor tool (beta, header `advisor-tool-2026-03-01`), the top-level `max_tokens` covers only the executor, meaning the model that answers the user. The advisor model runs as a separate sub-inference that this value does not bound.

Capping the advisor takes a second setting: `max_tokens` placed on the advisor tool definition, the `tools` entry with type `advisor_20260301`. This option exists in the Messages API only. In Managed Agents, where `advisor` is set in the agent's `multiagent` block, there are no `max_uses` or `max_tokens` options.

A task budget applied to the executor is no substitute, because the advisor's tokens do not draw from it.